Pressing Enter in Claude Code's `/plugin` or `/config` menu runs the text as typed, and a row takes precedence only when the user has moved to it with the arrow keys. That behavior dates from version 2.1.335 and applies equally to `/advisor`, `/color`, `/effort`, `/mcp`, `/model` and `/tui`. For those last six commands, the release also introduced Tab completion of their arguments.